**Does the Inference hooks recovery check need an "allow" back? Our policy engine would probably deny an unfamiliar prompt.**

A deny works too. After the circuit breaker in Claude Enterprise Inference hooks trips (sustained failures of your AI security server stop enforcement), any valid verdict to Anthropic's test request, allow or deny, resets the breaker and resumes enforcement.

Testing begins 3 minutes after the trip. Anthropic sends the request in the background, at most about once per minute, and no user's request is involved. Without a valid verdict, the breaker remains tripped and testing carries on. All of this holds only while your Inference hooks settings are unchanged since the trip; after any change, you reset the breaker by turning **Enforce verdicts** back on.